## `x-mcp-file`

`x-mcp-file` is the schema keyword that marks a file argument, meaning an argument of an MCP tool that takes a user's file from Claude. It goes on the object schema of a top-level argument inside the tool's `inputSchema`. This value describes a PDF of up to 50 MiB:

```json
"x-mcp-file": { "accept": ["application/pdf"], "maxSize": 52428800 }
```

The keyword is used with `io.modelcontextprotocol/files`, an experimental MCP extension in which breaking changes are expected. Claude sends files only to connectors that people add from the Connectors Directory.